Amara is building an activity timeline for a documentation agent. She wants a different icon for each thing that can happen to a file: Claude looked at it, created it, replaced a string in it, or hit a failure. So far she has guessed from which fields are present.

The Claude Messages API labels the outcome directly. A `text_editor_code_execution_tool_result` block has a `tool_use_id`, an optional `cache_control` and a `content` object, and `content.type` takes one of four values:

- `text_editor_code_execution_view_result`
- `text_editor_code_execution_create_result`
- `text_editor_code_execution_str_replace_result`
- `text_editor_code_execution_tool_result_error`

Amara can map each value to one icon and drop the guessing. These are also the four shapes that the block's `content` may have in the `messages` array of a `POST /v1/messages` request.